**Creating sessions behind a model gateway or in AWS GovCloud**

Two setups call for a different session-creation request in self-hosted Claude Managed Agents: a server whose model calls go to your own gateway (`inference.provider` of `gateway`), and AWS GovCloud. In both cases, create sessions without the `async_tools` field, spelled `asyncTools` in Java and PHP and `AsyncTools` in C# and Go. Outside AWS GovCloud, the async tools feature behind that field is offered with the `foundry`, `vertex`, `bedrock` and `anthropic` providers.